A Go worker for a bike-share support assistant shows an empty review list for one city operator, and the team lead wants to be sure that empty really means none. The company offers Enterprise Frontier Safeguards (EFS), holds the operator's bucket, and so reviews that operator's Safety Cases.

The worker narrows its Safety Case poll with the `user_profile_id` query parameter, set to the operator's user profile ID. That filter can miss a Safety Case. To check, the worker lists without the filter and matches the ID against `transcripts[].user_profile_id`.

| Language | Query parameter | Field to match |
| --- | --- | --- |
| Go, C# | `UserProfileID` | `Transcripts[].UserProfileID` |
| Java | `userProfileId` | `transcripts[].userProfileId` |
| PHP | `userProfileID` | `transcripts[].userProfileID` |

A case found by the unfiltered match and absent from the filtered poll is one the filter missed.